Three IP ranges, `160.79.104.0/21`, `153.61.216.0/21` and `2607:6bc0::/48`, are where an MCP server sees claude.ai web users coming from. All of those users share the ranges because Anthropic proxies claude.ai traffic through its own egress, the outbound path from Anthropic's side. The addresses are documented at https://platform.claude.com/docs/en/api/ip-addresses, and they also appear in `abuse-protection.md`, which the `build-mcp-app` skill in Anthropic's `mcp-server-dev` plugin ships as a reference file.